**Q: Is the system prompt that Claude Opus 5.5 runs with in the Claude apps secret? I assumed Anthropic never shows it.**

It is public. Anthropic publishes the system prompt that Claude Opus 5.5 uses on claude.ai and in the Claude apps as part of the Claude Platform release notes. You can read it here:

https://platform.claude.com/docs/en/release-notes/system-prompts/claude-opus-5-5

The address ends in the model's ID, `claude-opus-5-5`, so check that final segment to confirm you have the prompt for Opus 5.5. Keep the scope in mind as you read: the page covers the prompt used on claude.ai and the Claude apps. Claude Opus 5.5 is a legacy model that remains available, and Claude Opus 5.6 is the current Opus model.